**`anthropic-version: 2026-10-21`**

`anthropic-version` is a string header accepted by `GET /v1/compliance/organizations/{organization_id}/settings`, the endpoint in Anthropic's Compliance API that returns the settings enforced for an organization. The example curl call for this endpoint gives the header the value `2026-10-21` and sends it next to the bearer token that carries the Compliance API key.

```bash
curl https://api.anthropic.com/v1/compliance/organizations/$ORGANIZATION_ID/settings \
    -H 'anthropic-version: 2026-10-21' \
    -H "Authorization: Bearer $ANTHROPIC_COMPLIANCE_API_KEY"
```